**Finance asked why input tokens rose after we adopted the "free" Files API**

*We upload a product manual once and point to it in each customer question. I told them it cost nothing.*

The upload did cost nothing, and neither do listing, metadata reads, downloads or deletions on Claude's Files API. Using the file is a separate matter. When a Messages request references the manual by its `file_id`, the file content used in that request is priced as input tokens.

The Files API removes the need to re-upload the manual with every request. It doesn't take that content out of input token billing. For your estimate, count the manual's content as input on the Messages requests that use it.